**Is there a cap on how long the Claude API will work on one request, and can I lower it to, say, 20 minutes?**

Yes to both. The cap is the server timeout, which is how long the API works on one request, and it is 60 minutes by default. To shorten it, send the Resumable Messages beta header `resumption-2026-10-08` and set the top-level field `server_timeout_minutes` to an integer from 15 to 60. For 20 minutes, the request body includes this field:

```json
{
  "server_timeout_minutes": 20
}
```

The range means 15 minutes is the shortest setting, and the field can't extend the timeout past the 60-minute default.